**`docker compose up -d` for an MCP tunnel stack**

`docker compose up -d` starts the stack of a Claude Enterprise MCP tunnel on a Linux host that runs Docker Compose 2.24 or later. Run it from the deployment directory, and only after the connect token has been stored in `data/connect-token`. That token is the credential that Anthropic accepts from the stack's tunnel client.

```bash
docker compose up -d
```